Someone who runs Claude Code under tmux `-CC`, or who connects over SSH to Windows, gets the classic main-screen renderer, because Claude Code holds on to it in those two setups. Moving to the flicker-free fullscreen renderer there takes an environment variable: set `CLAUDE_CODE_NO_FLICKER=1`, which turns fullscreen on for that session.